**Running tools and reminding an executor in one agent loop**

An agent that runs its own tools (here through `run_your_tools`) and reminds the executor model to consult a stronger advisor branches on `stop_reason`. After `pause_turn`, re-sending lets the API complete the pending server tool. After `tool_use`, tool results go back, followed by any reminder. Anything else ends the run, and `MAX_TURNS` caps it at 10. This is the mid-conversation nudge pattern for the Claude API's beta advisor tool, in Python:

```python
NUDGE_TURN, MAX_TURNS = 2, 10
NUDGE_TEXT = (
    "You have not consulted the advisor yet. If the task has a non-obvious "
    "design decision or a failure mode you haven't ruled out, call advisor "
    "now before committing to an approach."
)
advisor_called = False
for turn in range(1, MAX_TURNS + 1):
    response = client.beta.messages.create(
        model="claude-haiku-5-5",
        max_tokens=4096,
        betas=["advisor-tool-2026-03-01"],
        tools=[
            {"type": "advisor_20260301", "name": "advisor", "model": "claude-opus-5-6"},
            # ... your other tools
        ],
        messages=messages,
    )
    messages.append({"role": "assistant", "content": response.content})
    advisor_called = advisor_called or any(
        b.type == "server_tool_use" and b.name == "advisor" for b in response.content
    )
    if response.stop_reason == "pause_turn":
        continue
    if response.stop_reason != "tool_use":
        break
    results = run_your_tools(response.content)  # tool_result blocks
    if results:
        messages.append({"role": "user", "content": results})
    if turn == NUDGE_TURN - 1 and not advisor_called:
        messages.append({"role": "user", "content": NUDGE_TEXT})
```